The StockPilot workshop README, in anthropics/cwc-workshops, describes the Claude Managed Agents sandbox as "the production-grade boundary." The sandbox is an isolated container per session with no access to the participant's machine, so participants don't need to gate the agent's Bash calls themselves. For the local-Bash equivalent of the pattern used in F1, the daily low-stock sweep task, the README points readers to Programmatic Tool Calling.